**I'm new to all this and building my first curl call to send something to a Managed Agents session on the Claude API. Which headers go on it?**

Anthropic's curl example for the beta Send Events endpoint (`POST https://api.anthropic.com/v1/sessions/$SESSION_ID/events`) sets four headers:

```bash
-H 'Content-Type: application/json' \
-H 'anthropic-version: 2026-10-21' \
-H 'anthropic-beta: managed-agents-2026-04-01' \
-H "Authorization: Bearer $ANTHROPIC_API_KEY"
```

The first says the body is JSON. The second gives the API version, and the third names the Managed Agents beta. The last one carries your Anthropic API key as a bearer token. Notice that the `Authorization` line uses double quotes, so your shell expands `$ANTHROPIC_API_KEY`; the other three contain no variables and use single quotes.